Kwame's release digest lists publishes as bare identifiers beginning with `cart_`, and readers keep asking what each one is. The rows come from `claude_artifact_published` activities in the Claude Compliance API feed, where the deprecated `title` field is no longer populated.

A `claude_published_artifact_id` starting with `cart_` marks a Code Artifact. To get its title, Kwame finds that artifact in List Code Artifacts and reads the `name` of the `versions` entry whose `id` equals the activity's `claude_artifact_version_id`.

```python
vid = activity.get("claude_artifact_version_id")
match = next((v for v in artifact["versions"] if v["id"] == vid), None)
title = match["name"] if match and match["name"] != vid else None
```

In this Python, `artifact` is the entry from List Code Artifacts. The lookup works only while the version is retained and the artifact isn't deleted. A `name` equal to the version id means the title is no longer kept.